**Q: I'm about to export employee data so I can try the people-report skill in Anthropic's human-resources plugin, and I don't want to redo the export. Which columns should I include?**

The people-report skill, from Anthropic's knowledge-work-plugins repository, asks you either to upload a CSV or to describe your data. It names these fields as helpful:

- Employee name or ID, department, and team
- Title, level, and location
- Start date, plus end date if applicable
- Manager, plus compensation if relevant
- Demographics, for diversity reports, if available

Three of these are conditional: end date, compensation, and demographics. If you don't have a file ready, describing the data is an accepted alternative to the CSV.